A newly hired bookkeeper takes over the contract paperwork at a small construction firm. Before looking at any single agreement, she wants an overall picture of the account she is using and of the workspaces available.

The Signeasy plugin for Claude, which its marketplace listing presents as a way to track contract status, activity and signers, has three tools named for accounts and workspaces:

```
signeasy_get_account_info
signeasy_get_account_summary
signeasy_list_workspaces
```

Account information and the account summary are separate tools, `signeasy_get_account_info` and `signeasy_get_account_summary`. The third, `signeasy_list_workspaces`, is named for listing workspaces. They sit alongside the plugin's tools for signature requests, contracts, documents and templates, and like the rest of the 24 tools on the Signeasy listing they start with the prefix `signeasy_`.